Support agents at an online furniture shop report that their returns-handling plugin vanished after this morning's upload. The repair will take hours, and the developer wants the agents working again now.

The Plugins API on Claude Platform allows a rollback when the withheld plugin is organization-owned and sits in a `manual` marketplace. The served version is the one members get, and `served_version_id` selects it.

1. Find an earlier version whose content scan does not withhold the plugin.
2. Set `served_version_id` to that version, which gives the plugin back to members.
3. Upload the fixed files as a new version and read its scan.
4. Once that scan reads `pass` or `warn`, set `served_version_id` to the fixed version.

The last step is required, because the rollback pins the plugin permanently and the fix is served only when someone chooses it.